A desktop support lead at an insurance firm is fielding two requests at once. The developers want an AI tool for their engineering work, and the analysts and project managers want one for theirs. He would rather not manage two separate installations. Anthropic's webinar "Deploying Claude Cowork across the Enterprise — with PayPal" speaks to this case. It stated that Claude Cowork is generally available, and that the Claude desktop app gives an organization one deployment covering the whole org. Within that one app the work divides by audience: Cowork is for knowledge work, and Code is for engineering. For the support lead, that means deploying the Claude desktop app once, with the analysts and project managers using Cowork and the developers using Code.